Finding a `claude_chat_created` entry with an Admin API key is possible, but following it to the chat itself takes a different credential. In the Compliance API, a Compliance Access Key is required to query or delete the underlying chats, files, and projects that activities refer to. Listing the activities needs only the `read:compliance_activities` scope on either key type. That listing is the Activity Feed, and its endpoint is `GET /v1/compliance/activities`.